**Advisor `max_tokens` as a budget signal**

The `max_tokens` field of the advisor tool (`advisor_20260301`, a beta on the Claude Messages API) works in two ways. It sets a hard ceiling on the thinking and text that the advisor model produces when the executor model consults it. The server also passes the advisor its remaining-token budget, which lets the advisor shape its response to fit. Truncation can still happen: in Anthropic's hard reasoning benchmark, around 10 percent of calls were cut at the minimum cap of 1024.